**Bringing back prompts across all MCP servers**

One setting in Claude Desktop on 3P returns approval prompts to the prompt-free read-only tools of all servers at once, though not in Auto mode or bypass permissions mode. Its side effects reach beyond those tools. Claude asks before built-in web searches, and users' standing approvals for other tools go unused in the Claude tab. Scheduled tasks keep relying on such approvals only when `mcpScheduledTaskApprovalLifetimeDays` has a value of `1` or higher. The managed-configuration key behind all of this is `mcpPersistentAlwaysAllowEnabled`, with the value `false`.